# Briefing: Rakuten's main lesson from deploying AI agents

**Who is speaking.** Yusuke Kaji is General Manager of AI for Business at Rakuten, a global technology company with over 70 businesses spanning e-commerce, travel, fintech, digital content, and communications. He spoke with Anthropic in a Q&A about Rakuten's adoption of Claude Managed Agents, a suite of composable APIs for building and deploying cloud-hosted agents at scale.

**The lesson.** Asked for the biggest lesson of the journey, Kaji named a hypothesis that he said Rakuten had validated along the way. In his words, "you need to completely transform the way you work to maximize the 'marginal returns to intelligence.'" He called this the company's biggest learning. One change he described earlier in the conversation concerns delegation: now that an agent can work for hours, employees share an objective or end state and the agent decides which tasks to do. His summary was "we delegate goals, not tasks."

**The difficulty.** "AI-nization" is the name of Rakuten's company-wide AI strategy, under which the company moved from using Claude Code to speed up software development to building agents for every business function. Kaji did not present it as easy. He said AI-nization is tough, and also that it is a required step for anyone who wants to fully realize the potential of agentic systems.

**The goal.** Kaji described the end state Rakuten is building toward as simple: the company becomes an entity that lowers the cost of innovation. The purpose he gave for lowering that cost is to let Rakuten accelerate its contribution to society. He stated this as a destination the company is working toward, not as a result already achieved.